**How does Claude Managed Agents tell me about errors, and which events show that it's already handling one?**

Three events matter here. Claude Managed Agents (beta) retries transient errors automatically and announces the retry at two levels:

- `session.status_rescheduled` means a transient error occurred and the session is retrying.
- `session.thread_status_rescheduled` means a session thread hit a transient error and is retrying.

An error during processing is reported by `session.error`. That event includes a typed `error` object, and the object has a `retry_status` field (`retryStatus` in the Java and PHP SDKs, `RetryStatus` in C# and Go). Since a rescheduled event describes a retry that the platform is already making, it differs from `session.status_terminated`, which means the session ended.